A `400 invalid_request_error` on a Claude API request that includes the beta `advisor_20260301` tool can come from the choice of models. The planning model in the tool definition (the advisor) cannot be less capable than the main model on the request (the executor). A `claude-opus-5-5` executor, for instance, pairs validly with `claude-opus-5-6` or `claude-opus-5-5`, and `claude-opus-4-6` is not among its valid advisors. The advisor tool rejects such invalid pairs with that error.